**Q: If validation failures move elsewhere, what are MCP Protocol Errors still used for with tools?**

The specification text in SEP-1303, a Final Model Context Protocol (MCP) proposal created 2025-08-05, says tools have two error reporting mechanisms. Protocol Errors are the first. They are standard JSON-RPC errors, used for issues like unknown tools and server errors.

A call to a tool the server doesn't have is thus still a Protocol Error, as is a server error. The second mechanism, Tool Execution Errors, is reported in tool results with `isError: true`, and input validation errors belong there. Keep in mind that the MCP client catches Protocol Errors at the application level and the model doesn't see them. The SEP is a historical record; the current specification is authoritative.